**`MonitorInput` fields**

`MonitorInput` is the input type of the built-in `Monitor` tool in the TypeScript Agent SDK, which streams background events to Claude. It holds `description`, `timeout_ms`, an optional `command` string and an optional `ws` object, with exactly one of those last two provided. The exported type shows `timeout_ms` as required because the schema fills in the default; a call that omits it validates anyway.

```typescript
type MonitorInput = {
  description: string;
  timeout_ms: number;
  command?: string;
  ws?: {
    url: string;
    protocols?: string[];
  };
};
```